**Q: How do I attach my own structured data to a Confluence page?**

Use content properties, which are arbitrary JSON attached to pages, blog posts, comments, attachments and spaces. The confluence-api skill in Anthropic's claude-tag-plugins repository lists `GET /api/v2/pages/{id}/properties` for listing a page's properties and `POST` on the same path for creating one. The POST body is a key plus a value that can be any JSON:

```
{"key","value":<any JSON>}
```

An individual property sits at `/api/v2/pages/{id}/properties/{propId}`, which supports `GET`, `PUT` and `DELETE`. An update with `PUT` requires `version.number`.